Console links for Claude Managed Agents have to name a workspace before Claude necessarily knows which one the founder uses. The starting value is `default`, which works when the founder's API key is in the default workspace. For any other key, a single note tells the founder to change workspace with the picker, and Settings → API Keys reveals the key's workspace. Any Console URL the founder pastes settles the question, because the workspace ID taken from it goes into all links from then on. This is how the launch-your-agent skill instructs Claude to handle the `<workspace>` segment.